Cognition tests new models for its AI software engineer Devin with its own internal evals, or evaluation tests. CEO Scott Wu told Anthropic that one measures how well a model mechanically performs an edit in a file, another measures locating the right codebase files for an issue the user described, and end-to-end evals cover what a software engineer would be expected to do. Co-founder and CPO Walden Yan said the long set of evals gives Cognition confidence that swapping in a new model doesn't regress important product behaviors.